**Why do roles and groups come back for every linked org while projects don't?**

*Claude Compliance API, key covers our parent organization. Bug?*

That's expected, because you're calling two different endpoint families.

Roles and groups belong to the directory endpoints, along with organizations and users. For a key that covers the parent organization, the top-level container of a Claude Enterprise tenant, these endpoints return data from every linked organization, whether it is a claude.ai organization or a Claude Console organization.

Projects belong to the content endpoints, along with chats, files, project attachments, and sessions. Content endpoints serve Claude Enterprise data only. The chat, file, and project endpoints in particular return claude.ai chats, files, and projects.